A founder of a small travel-booking startup wants to learn how to test the multi-step assistant her company built, but her week is full and she cannot commit to a live session. She also wants cases drawn from companies like hers instead of theory.

The webinar "Evals for AI Agents: How Product Builders Get the Most Out of Every New Model" fits both needs. It is listed on claude.com as on demand, and it is a session on evaluating AI agents from Anthropic's Applied AI team. Its featured speakers are Preston Tuggle and Jimmy Chan, both of Applied AI at Anthropic. Anthropic says viewers will see real examples from startups building on Claude. She can find it at https://claude.com/resources/webinars/evals-for-ai-agents-how-product-builders-get-the-most-out-of-every-new-model.